**Q: If I want Zoom RTMS transcripts to stay in English and never switch language on their own, is turning off `enable_lid` the way to do it?**

A: Yes. Setting `enable_lid: false` fixes the language with no auto-switching, and `src_language` names the language, where 9 means English. The third transcript parameter is `content_type`, set to 5 for TEXT. These values come from the manual WebSocket example in the RTMS skill of the partner-built Zoom plugin (anthropics/knowledge-work-plugins), which places them under `media_params` in the handshake that the client sends on the media WebSocket:

```javascript
transcript: {
  content_type: 5,            // TEXT
  src_language: 9,            // English
  enable_lid: false           // Fixed language, no auto-switch
}
```